Who should decide which language model handles a given security task? At one code security vendor, the answer is the vendor itself: "Operating at the application layer, we see model benchmarking and selection as our responsibility—not the customer's," said Product Marketing Manager Chushi Li, while noting that anyone may request a particular model. The choice rests on benchmarks against real-world data and performance monitoring across more than 1,000 customers, according to Staff Engineer Bence Nagy. Both work at Semgrep and spoke in Anthropic's case study.